An operations director at a private equity firm is drafting a one-page request for the managing partners. He has three needs on his list: analysts want live access to financial data platforms, the investment committee wants analysis of institutional quality, and someone has to help staff get started. He has been assuming that each need calls for a separate solution.

Claude for Financial Services includes a component for each one. Financial data connections give Claude access to financial data tools. Specialized Skills serve institutional-grade analysis and frameworks, with financial analysis and valuation as examples. Expert implementation support comes as tailored onboarding, training, and best practices. In his request, the director can name Claude for Financial Services once and match its three parts (data connections, Skills, and implementation support) to the three needs.